Not every model can be used with async tools in Claude Managed Agents, which is in beta. A developer who sets `async_tools` on a new session that involves such a model gets a 400, and the message says which model is at fault. Picking a supported model or dropping the field resolves it. The failure is recognizable by the words `does not support async tools` and the code `async_tools_unsupported`. Read the message text, because another creation error uses the same code.